A TypeScript bookkeeping agent streams tool-using replies. Claude refused halfway through one, a second model finished it, and the saved turn still holds the first model's tool call. A teammate's Java agent never needed cleanup for this.

The history handling of client-side fallback (beta) differs by SDK. In TypeScript, `betaRefusalFallbackMiddleware()` removes only the `fallback` blocks, which mark model handovers. Python and Ruby do the same. After a fallback partway through a stream, the developer has to leave out these blocks from before the turn's last `fallback` block: thinking, `connector_text`, `tool_use`, and `server_tool_use` with no result.

PHP does slightly more. Its `RefusalFallbackMiddleware` drops unanswered `tool_use` blocks, on streaming requests only, and the rest is the developer's job. C#, Go and Java remove all of them automatically.